**We've got `includeContext: "allServers"` in our MCP server's sampling calls, copied from an older example. Still fine to use?**

Plan to move away from it. The Model Context Protocol proposal SEP-1577 (created 2025-09-30) soft-deprecated every `includeContext` value other than `"none"` in `sampling/createMessage`. The two affected values, `"thisServer"` and `"allServers"`, were fenced behind a client capability, `sampling.context`. The proposal says servers SHOULD avoid both because they may be removed in future spec releases. The deprecation was soft, so SEP-1577 discouraged the values without removing them. `"none"` is unaffected. Because the proposal is kept as a historical record and omits later changes, look at the current MCP specification and its changelog to see where these values stand now.